**My understanding is that the Bitsight connection for Claude brings real account data into the chat, and isn't limited to describing the API. Correct?**

Correct. Reading Bitsight data is one of the key capabilities of the Bitsight MCP server, the server that links Claude to an organization's Bitsight data. It can pull company ratings, findings, alerts, vendor portfolios, and threat intelligence directly into a Claude conversation. If you ask for a company's rating or the contents of a vendor portfolio, the data itself arrives in the chat. Describing the API, such as reading OpenAPI schemas, is a separate capability that the same server also offers.